**Limiting where Claude Tag can use GitLab**

An admin who wants Claude to reach GitLab from only some channels has to think about this ahead of the save step. Claude Tag turns a service's initial credential on everywhere, across all workspaces and channels, the moment **Connect** is clicked. This behavior applies to the first credential added for that service from Organization settings > Claude Tag > Claude's connectors.